**Any numbers on the silence reminder for Claude Fable 5.2? I need benefit versus overhead.**

Anthropic tested it on multi-turn coding tasks. The reminder cut the longest silent stretch roughly in half, and neither tokens nor time rose noticeably.

The mechanism lives in your harness, the code that runs the agent loop. It watches for consecutive tool-calling steps that leave the user nothing to read, and after several it appends a turn-scoped system message following the latest tool results: "The user hasn't heard from you in a while: say in a few words what you're doing, then continue." Turn-scoped system messages are in beta (`clear_at: "next_user_message"`, `mid-conversation-system-clear-at-2026-08-21` header) and require a platform with mid-conversation system messages. Keep each reminder in `messages` afterward, since removing one invalidates later thinking blocks.